**Choosing a Workload Identity Federation path for AWS workloads calling the Claude API**

Workload Identity Federation (WIF) lets an AWS workload authenticate to the Claude API by exchanging an identity token that AWS has signed. The token follows the OpenID Connect (OIDC) format. There are two ways to obtain one, and the choice depends on where the code runs.

*Is the workload a Lambda function, an EC2 instance or an ECS task?* Use the AWS Security Token Service (STS) `GetWebIdentityToken` API. It is the recommended path, and it works anywhere the workload holds AWS credentials.

*Is the workload on EKS?* Both options are open. The STS path works there too. The alternative is the Kubernetes projected-token path, which takes fewer configuration steps but functions only inside a pod.

*Does the code run on more than one kind of compute?* STS fits this case. `GetWebIdentityToken` returns an AWS-signed OIDC token that asserts the caller's IAM identity, and it relies on the ambient AWS credentials that the workload already has. A single integration therefore covers Lambda, EC2, ECS and EKS. A team with an EKS service and a Lambda function could not use projected tokens for the function, because a function is not a pod.

Before you begin, confirm three practical prerequisites:

- The workload, whether an EKS pod, ECS task, Lambda function or EC2 instance, has an IAM role attached.
- The `aws` CLI or an AWS SDK is available in the workload.
- You have permission in the Claude Console to create service accounts, federation issuers and federation rules for your Anthropic organization.